"When is it ready for outsiders?" Tomás, a technical lead, keeps hearing this from his sales colleagues about an assistant that his team wrote to automate setup work. He needs a release bar that he can defend.

One comes from the Cresta team, which recommends dogfooding your products, that is, using them inside your own company before customers do. Conductor, Cresta's agent builder built on the Claude Agent SDK, ran as an internal tool first. It became a product only once its output matched what an engineer with deep AI expertise would build. The internal stage let Cresta's forward-deployed team learn which development tasks could become repeatable and what builders needed to inspect.

Tomás can apply the same test: keep the assistant in internal use, compare what it produces with what an AI expert on his team would build, and release it when the two match.